# Why MCP cycles overlap

Eight months of work go into each Model Context Protocol (MCP) specification release, yet a new release appears every six months. The two numbers fit together because of a two-month overlap. While one release is still 2 months from publication, planning for its successor is already beginning. The MCP release cycle lists this point as the milestone "Next-cycle planning begins," and during those two months both cycles are running at once.